**`[]anthropic.AnthropicBeta`, `.addBeta()` and `.betas()`**

These are the forms that carry two beta names, each identifying an experimental Claude API feature, in the Go, Java and Rust Claude SDKs. Go fills `Betas` with a typed slice:

```go
Betas: []anthropic.AnthropicBeta{"feature1", "feature2"}
```

Java chains one call per name:

```java
.addBeta("feature1").addBeta("feature2")
```

Rust passes both names to one method:

```rust
.betas(["feature1", "feature2"])
```

In all three languages the SDK sends the `anthropic-beta` header on the caller's behalf.